Suppose a team member has already connected a tool to their own claude.ai account and tags Claude in a Slack channel with a request that needs it. Once Claude Tag has launched, Claude can use that member's connector for that member's requests. Approval comes from the member, and no connection has to be made in admin settings. In Claude Tag, this kind of tool access is called personal connectors.